**Q: Can I just send a coworker the Claude plugin I customized, or does she have to redo the whole setup?**

You can send it. A customize session in Claude ends with a packaged `.plugin` file, which holds the plugin's skills as rewritten for your team. Pass that file to your coworker, and she installs it by going to the plugins page and selecting **Add** › **Upload plugin**.

Be aware that in Claude you can't edit a plugin that a teammate shared with you. Sending the file is also only one of three ways to share. You can instead host the plugin on GitHub in a repo set up as a marketplace, or hand it to an admin to add for your organization.